**Q: How much context do clearing and compaction actually free when they fire together? I'd like real numbers.**

One measured example comes from the Claude Cookbook's context engineering guide (March 20, 2026), where a research agent ran on the Claude API with tool-result clearing, compaction and the memory tool all active. At turn 5, clearing (`clear_tool_uses_20250919`, which drops old tool results) removed 2 tool results and freed about 81,993 tokens. Compaction (`compact_20260112`) then replaced the prior turns with a summary of about 2,839 tokens. Context fell from 169,938 tokens at turn 4 to 4,901 tokens at turn 6.

These figures describe a single run with demo-tuned triggers of 200,000 input tokens for clearing and 180,000 for compaction, using the betas `context-management-2025-06-27` and `compact-2026-01-12`.